**Q: I'm new to TestDino and my account can see a few organizations. Is Claude going to quiz me about which one I mean every time I ask something?**

It shouldn't, under the testdino-health skill in the TestDino plugin from the anthropics/claude-plugins-community repository. The skill has Claude call TestDino's `health` tool, which confirms the organizations and projects you can access, and then pick the correct organization and project from the response. After that call, Claude is told to ask which organization or project you want only if the correct target is still ambiguous. When the response makes the target clear, no question is called for. When several projects could still fit your request, asking you is the prescribed step.